An analyst upgrade or a consensus earnings-per-share (EPS) figure found through Kensho search is documented with three items in an earnings preview from the S&P Global plugin's earnings-preview-beta skill. The report template asks for a quoted excerpt, then a link whose address placeholder is `https://[source-url-from-kensho-search]`, then the query text. For ratings and price targets, the query is `search("[TICKER] analyst ratings price target upgrades downgrades")`, filed under News & Analyst Commentary. For consensus numbers it is `search("[TICKER] earnings estimates consensus EPS revenue upcoming quarter")`, filed under Estimates & Consensus.